**Which library creates the Word file in the Resume Generator demo?**

*I've built document pipelines before and I'm reading through the Claude Agent SDK demos. What does the resume one rely on to get a Word file out?*

It relies on the `docx` library. In the Resume Generator demo from the anthropics/claude-agent-sdk-demos repository, `docx` handles Word document generation. The library comes into play after the research phase: once the demo has searched the web for the person's background, it generates a JavaScript file that uses `docx` to create the resume, and then it runs that script. The result is a professional one-page `.docx` file, saved as `agent/custom_scripts/resume.docx`.